# Kickoff checklist: permissions to collect before federating Azure with the Claude API

Workload Identity Federation (WIF) with Microsoft Entra ID touches an Azure subscription, an Entra tenant and an Anthropic organization. The setup has four steps on every Azure platform, and the first three depend on permissions worth confirming early.

**Step 1: register the token audience.**
- [ ] Someone can create one app registration and its service principal in the Entra tenant.

This registration represents the Claude API, and all workloads in the tenant share it. It comes first because Entra refuses tokens for an audience that the tenant does not contain. Skipping it produces "resource not found in tenant", coded `AADSTS500011` at the Entra token endpoint and `AADSTS50001` at the managed identity endpoints.

**Step 2: set up the platform identity.**
- [ ] The Azure subscription allows assigning managed identities, for workloads on App Service, Functions, Container Apps, VMs or VM Scale Sets.
- [ ] For Azure Kubernetes Service (AKS), it allows configuring Entra Workload Identity instead.

**Step 3: configure Anthropic.**
- [ ] The tenant ID is on hand. The Azure portal shows it under **Microsoft Entra ID → Overview → Tenant ID**.
- [ ] Someone can create service accounts, federation issuers and federation rules in the Claude Console for the organization.

Here the tenant's Entra issuer is registered, a service account is created, and a federation rule is written to match the token's claims. Those claims look alike on AKS and on the managed identity platforms: the issuer is specific to the tenant, and `sub` and `oid` both hold the managed identity's object ID.

**Step 4: exchange at runtime.** The workload swaps its Entra token for an Anthropic access token and calls Claude with the result.